**Am I right that in Product Tracking Skills the implementation guide and the actual code come from two different commands?**

That's correct. The Product Tracking Skills plugin, found in the Claude plugin marketplace, splits those jobs between two skills. /product-tracking-generate-implementation-guide provides SDK-specific patterns, and it runs after the tracking plan has been designed. /product-tracking-implement-tracking follows as the final step of the initial lifecycle, and it generates three kinds of output: typed wrapper functions, identity management and integration code. The plugin's listing describes that output as ready for your codebase. If code is what you want, /product-tracking-implement-tracking is the command that produces it.